Site permissions in Claude Code's Chrome integration control where Claude can act. To let Claude work on a site, approve it when Claude Code asks. Auto mode, a permission mode that uses a classifier, adds a shortcut: when the classifier itself approves a browser call to a site, the Claude in Chrome extension can skip its own per-site check for that call. The shortcut does not apply if your permission rules deny any site to Claude in Chrome.